A trust officer asks for a review of a family trust's private holdings and sees that one platform came up empty. She needs to know whether data is still on its way or whether the trust simply has nothing there. The alts-brief skill in Anthropic's Claude for Financial Advisors plugin keeps these apart. When a platform read returns `NOTHING FOUND`, the platform was reached, searched, and holds nothing for this household. Claude writes that as an empty result, together with the search the read reports. It never shows it as a "— pending" row, because that would say the data is still to come. Nor does it raise a candidate question asking which client was meant, because that would say someone else was found.